# Self-test: where does this Claude Code session compact?

In each case, nobody has set an auto-compact window, the limit on how full the context gets before Claude Code compacts the conversation. The baseline is the model's context limit, and each question tests an exception.

**1. Opus 4.6 without extended context.**
It compacts at the 200K boundary. Sonnet 4.6 without extended context does the same.

**2. Sonnet 5 on the Anthropic API with nothing unusual configured.**
It compacts near 400K tokens, like other current models with a native 1M window, or later in some cases.

**3. Sonnet 5, with this variable set:**

```text
CLAUDE_CODE_DISABLE_1M_CONTEXT=1
```

Compaction comes at the 200K boundary. The variable has that effect on models with a native 1M window, the Fable models included.

**4. A model ID of `my-gateway-opus`, an LLM gateway alias that Claude Code doesn't recognize.**
Claude Code assumes a context window for the unrecognized ID and compacts at that assumed window.

**5. Opus 4.7, with about 200K tokens of system prompt, tools, and instruction files in every request.**
The load is above the threshold of about 180K tokens, so Claude Code raises the window above 400K for that conversation. Running `/autocompact` in a terminal session shows the raised size.

**6. In case 5 you see `Raised this conversation's auto-compact window`. Should you set a smaller window?**
No. A smaller window can refill right after each compaction. Use fewer tools or shorten the instruction files.

**7. A cloud session. Is the threshold guaranteed to be reached before compaction?**
No. Cloud sessions can compact before these thresholds.